**Briefing: defaults and overrides in Bedrock agent toolsets**

Teams that manage a Managed Agents agent on Amazon Bedrock with the Anthropic Terraform provider's `anthropic_beta_bedrock_agent` resource should know which tool settings apply when nothing is specified, and what happens when a setting is deleted.

*Defaults.* For tools from an MCP server, `tools.mcp_toolset.default_config.enabled` is true if not specified. For the memory tools, `tools.memory_toolset_20261030.default_config` defaults to `enabled` true and `permission_policy` `always_allow`.

*Removal.* Deleting a setting does not by itself return it to the default. Removing the MCP toolset's `default_config.enabled` from the configuration keeps the current value. The same holds for the memory toolset's `default_config`. In both cases, editing or moving the entry in the list can reset the value. Suppose an MCP toolset was applied with `enabled = false` in `default_config` and the line is later deleted: the value stays false, but a later edit or move of that list entry can reset it.

*Overrides.* A toolset's default can be replaced for one tool through its `configs` list. An entry in `tools.mcp_toolset.configs` may set the Boolean `enabled`, which says whether that MCP tool is enabled, and a `permission_policy` for that tool. An entry in `tools.memory_toolset_20261030.configs` has the same two optional attributes, where `enabled` governs whether the tool is enabled and available to Claude. In either toolset, the values in the entry override the `default_config` setting for the tool that the entry names.